**I have full admin rights in our AWS account, so I assume I can hook a KMS key up to Claude today. Is anything else needed on the Claude side?**

AWS rights cover only half of it. Customer-managed encryption keys (CMEK) with AWS KMS have organization-level prerequisites in Claude too:

- CMEK has been turned on for your organization.
- The Compliance API is on.
- Anthropic has approved your organization for Access Transparency.

Your role in Claude also matters, and the required role depends on the product. On Claude Platform, the person doing the setup has to be an Organization Admin. On Claude Enterprise, that person has to be an Owner or the Primary Owner.